**Q: If I delete a thread in a Cowork project, do I lose the spreadsheets Claude made in it?**

Delete it from the thread's menu in the project, and the files that Claude made stay with the project, in a folder named after the thread. A file already there with the same content isn't added twice, and any other file with a taken name gets a number, such as `costs 2.xlsx`. If the project can't keep the files, for example because one can't be read, the app asks again before deleting them with the thread. Deleting from elsewhere, such as **Recents**, deletes the files Claude saved outside your folders. Projects have threads if your organization deploys Claude Desktop with its own model provider and has turned on the project coordinator.